**Handing over a camera manual without extracting its text**

Customers of a photography gear rental shop want a quick overview of each camera before pickup. The manuals are PDFs, already held as base64 strings in the shop's C# service, and the developer is unsure how to attach one and which format fields to fill in.

PDF input in the Claude C# SDK uses a document block. The user message carries a `DocumentBlockParam` holding the file and a `TextBlockParam` holding the instruction:

```csharp
new UserMessageParam {
    Content = new List<ContentBlockParam> {
        new DocumentBlockParam { Source = new Base64PdfSource { Data = base64String } },
        new TextBlockParam { Text = "Summarize this PDF" },
    },
}
```

Only `Data` is supplied here. `Base64PdfSource` sets `MediaType` to `"application/pdf"` and `Type` to `"base64"` on its own, so neither appears in the shop's code.